**Q: My fallback model doesn't support prefill, so ending `messages` with an assistant turn gives a 400. Doesn't that make it impossible to continue a refused response there?**

The credit token covers that case. Prefill means ending `messages` with a partial `assistant` message that the model continues, and models that don't support it normally return a 400. In the beta Claude Messages API, a retry that carries the `fallback_credit_token` from a refusal's `stop_details` may append one `assistant` message with the partial content streamed before the refusal. When you use that appended-assistant form on a model that otherwise disallows assistant-turn prefill, the token also authorizes that one prefill. The form isn't available with `output_format` set or forced `tool_choice`.